An IT volunteer at a community theater has been asked to get the treasurer's Gmail sorted automatically. She has the script on her laptop but nothing yet that lets it talk to Google.

The Accounting Email Listener, a Python script in the email-agent demo of anthropics/claude-agent-sdk-demos, needs two things from Google Cloud Console. First, she creates a project or selects an existing one, opens "APIs & Services" > "Library", searches for "Gmail API" and enables it. Second, she opens "APIs & Services" > "Credentials", clicks "Create Credentials" > "OAuth client ID", and chooses "Desktop app" as the application type. She downloads the credentials as `credentials.json` and places the file in the email-agent directory. That file contains sensitive data, so she must never commit it to version control.